**Unpinned marketplace entries with no credential**

Two server behaviors switch off automatic installs and updates for a Claude Desktop on 3P git plugin marketplace whose entry has neither a pin nor a credential. In the first, the server doesn't answer. In the second, the server redirects git to a public host. Either way, Claude Desktop leaves the plugins listed in that marketplace's `marketplace.json` catalog uninstalled or un-updated as far as automatic action goes. The redirect case can be recognized by the `main.log` message "its address leads to a public host".